`GetEnvironment` and `ListComplianceActivities` are IAM actions on Claude Platform on AWS, and each authorizes an endpoint added there in June 2026.

| IAM action | Endpoint | Purpose |
|---|---|---|
| `GetEnvironment` | `GET /v1/environments/{id}/work` | Lists pending work for a self-hosted sandbox |
| `ListComplianceActivities` | `GET /v1/compliance/activities` | Compliance API Activity Feed |

The work endpoint became available on June 10, 2026, and the Activity Feed on June 9, 2026.